**Pre-launch checklist for a conversation replay harness on Claude Haiku 5.5**

Some teams test prompt pipelines by saving multi-turn conversations from production and sending them to the Claude API again later. On Claude Haiku 5.5 those saved turns can contain `thinking` blocks, which the model can emit even when a request never mentions thinking, since adaptive thinking is on by default. Work through these checks before the harness runs.

1. **Find out which account made each recording.** Claude Haiku 5.5 ties its thinking blocks to their origin. They are usable in the producing account and in accounts linked to it, and nowhere else.

2. **Compare that with the account that the harness uses.** If the two are the same, the restriction has no effect. It applies solely when stored conversations are replayed through a different account, for instance when production traffic is recorded in one account and the tests run in an unlinked one.

3. **Route mismatches back to their origin.** For conversations that would cross accounts, replay each one through the account that generated it. Saving the originating account next to every recording makes this routing straightforward.

4. **Leave earlier turns unedited.** When thinking blocks are sent back, add new turns only at the end. Altering previous turns invalidates the blocks on Claude Haiku 5.5.

5. **Reset token baselines.** If the harness compares usage against numbers from Claude Haiku 4.5, expect a jump. Equivalent input comes to approximately 30 percent more tokens on Claude Haiku 5.5, with the actual figure varying by content. Multi-turn replays grow beyond that, because Claude Haiku 5.5 keeps thinking blocks from all earlier assistant turns in context as input tokens, whereas Claude Haiku 4.5 kept only those of the latest turn. Thinking block clearing removes older blocks.